**Frontend design with Claude Opus 4.5 and Claude Opus 4.6**

Claude Opus 4.5 and Claude Opus 4.6 can build complex, real-world web applications, and their frontend design is strong. That ability comes with a caveat for developers on the Claude API: when a prompt gives no design guidance, models can fall back on generic patterns. Users call the resulting look the "AI slop" aesthetic. A developer who wants a distinctive, creative interface from Claude Opus 4.5 or Claude Opus 4.6 should therefore put explicit aesthetic direction in the system prompt.